**Spotting the surcharge from a one-off prompt ending**

How can a developer tell that caching enabled with a top-level `cache_control` field on the Claude API is costing money for nothing? The trouble arises when prompts share a long beginning but close with content used only once, because automatic caching places its breakpoint past that ending. Two symptoms appear together in response usage: tokens are written to cache on each and every request, and tokens read from cache fall short of the full shared prefix every time. The fields to check are `cache_creation_input_tokens` for writes and `cache_read_input_tokens` for reads.